Lucía's Model Context Protocol (MCP) server exposes six fixed weather-station files. Their contents change constantly, but the set of files never does. She assumed that change reporting was all or nothing and was about to build list notifications she doesn't need.

In the MCP 2026-07-28 schema, the `resources` field of `ServerCapabilities` (the object describing what a server supports) has two flags that a server declares independently. Lucía needs only `subscribe`, for updates to individual resources:

```json
{ "resources": { "subscribe": true } }
```

A server whose collection grows and shrinks, but which doesn't report edits to single items, declares only `listChanged`, for notifications about changes to the resource list:

```json
{ "resources": { "listChanged": true } }
```

A server that supports all resource notifications sets both:

```json
{ "resources": { "subscribe": true, "listChanged": true } }
```